The `ask` branch in the simple Python streaming loop for Claude Managed Agents sits inside the case for `agent.custom_tool_use`, so it handles approval for custom tool calls only. Built-in tools and MCP tools are outside it, and the developer has to add a separate `ask` branch to the loop for them. In the excerpt, `approved_by_user` is a function that the developer writes.

```python
match event.type:
    case "agent.custom_tool_use":
        match event.evaluated_permission:
            case "ask":
                approved = approved_by_user(event.name, event.input)
```